**Q: We're halfway through the month and I think we might blow past our ad budget. Does the PaidSync plugin for Claude have anything for that?**

That question belongs to the plugin's `budget-pacing` skill, which PaidSync intends for anyone asking whether they will overspend the monthly budget or asking about pacing in general. The same skill takes the related money decisions: where to add budget or move it, which channel is worth it, and whether to scale. It is also the one to use for questions about a spend cap or alert, or about a promo budget. If the conversation leads to a change in an account, the PaidSync plugin instructs Claude to make it only after you say yes.